**Q: Which extra hosts does Claude Code need when the org logs in through our identity provider?**

For single sign-on (SSO), allow `sso.claude.com`, part of the browser sign-in flow, and `api.workos.com`, used in the browser you sign in with. SSO sign-ins can fail if a proxy blocks `sso.claude.com`.

`auth.workos.com` is conditional. Open your identity provider's SSO settings for Claude and look at the redirect URI or Assertion Consumer Service (ACS) URL: if it is on that host, allow it.

A fourth host, `setup.workos.com`, serves the setup pages that open in your browser when you set up or manage SSO or SCIM provisioning from claude.ai's organization settings.